Yuki is writing an internal cheat sheet for teammates who handle Claude API notifications. Logs show short names like `deployment_run.failed`, while her teammates' discussions use long object names, and she keeps looking up which matches which.

A naming pattern links them. Event data types in the Claude API's beta webhooks are named `BetaWebhook<Resource><Event>EventData`, and each has a fixed `type` value. The resource is the part of `type` before the dot, the event is the part after it, and underscores give way to capitalized words. `BetaWebhookAgentArchivedEventData` has `type: "agent.archived"`. `BetaWebhookDeploymentRunFailedEventData` has `type: "deployment_run.failed"`. `BetaWebhookSessionRequiresActionEventData` has `type: "session.requires_action"`. Going the other way, `environment.deleted` corresponds to `BetaWebhookEnvironmentDeletedEventData`. Yuki also notes that these objects appear in the `data` field of the `BetaWebhookEvent` payload, whose own `type` is always `"event"`.